Before adding the company's Ethereum treasury wallet to Tres Finance, a security-minded head of finance asks exactly which details get sent for it.

The tres-wallets-upload skill in the TRES Finance plugin for Claude Code passes one object per on-chain wallet to the GraphQL mutation `updateBatchInternalAccounts`. Each object carries five fields: `name`, `identifier` (the address), `parentPlatform` (the network), `tags` as a list, and `enforceCollectTransactions` set to `true`.

```json
{
  "name": "Treasury Hot",
  "identifier": "0xABCD...",
  "parentPlatform": "ETHEREUM",
  "tags": ["defi", "treasury"],
  "enforceCollectTransactions": true
}
```

The field `platformKeys`, which the skill's exchange flow builds from exchange credential fields, is not included for on-chain wallets. For the treasury wallet, then, the payload is its label, address, network, tags and that one flag.